A warehouse supervisor has little desk time. He would like an inventory tool but assumes he would have to direct the AI at every turn, telling it which file to open and which piece to build next. On Spring.new, a platform where business teams create custom applications through natural language prompts, that work falls to Claude, which runs on Google Cloud's Vertex AI. Anthropic's customer story states that Claude operates autonomously throughout the application-building process, whether that means gathering data, examining files, or building components based on user needs. That process covers context analysis, architecture planning, multi-integration development, iterative enhancement and error resolution. The supervisor states what he needs and can then refine the application in natural language.